**Previewing recipients and approving sends in Claude**

Writing a newsletter or promotional email, picking a template for it, and checking exactly who can receive it are tasks that one Claude marketplace plugin says it handles. Every send, and every scheduled send, waits for the user's approval under that plugin's description. These claims come from the marketplace listing of "Email Marketing & Pop Ups - Poptin", the plugin that runs Poptin email campaigns in Claude.